Teams that maintain their own Dockerfile for sandboxes risk two problems if they carry the same image across an upgrade of self-hosted Claude Managed Agents on Kubernetes: sessions may be missing features, or they may not start. A rebuilt and pushed image is therefore part of every upgrade. Before rebuilding, check the team's Dockerfile against the one shipped in the new release's archive, located at `kubernetes/sandbox/Dockerfile`.